Moving a workload identity federation rule from one workspace to another takes a single field in the Claude API, provided the rule is enabled for just one workspace. The new workspace takes over and the old enablement is dropped. Rules enabled for several workspaces get a 400 error from this approach and are handled through the `/federation_rules/{federation_rule_id}/workspaces` sub-resource. The single-workspace field, sent to the beta Update Federation Rule endpoint, is `workspace_id`.